The Resend connector, an MCP server listed in the Claude marketplace, manages broadcast campaigns on the Resend email platform. It can create, send, list, get, update and remove them. Its listing names three supported features for broadcasts: scheduling, personalization placeholders and preview text. The tools `create-broadcast`, `compose-broadcast` and `get-broadcast` are among those the connector provides.